Changes staged during a merchant agent session in Anthropic's `commerce-agents` repository are stamped with the `operator` value that the host puts in `MerchantSessionContext`, beside `session_id` and `merchant_id`. Provenance and approval marks must last for the session, so the host retains a `MerchantSessionState` for each one. Memory extraction happens once the reply is done and uses `memory_model`. With `agent` as a `MerchantAgent` from `merchant_agent_runtime` and `to_sse` taken from `commerce_common.streaming`, these pieces meet in `stream_turn` and `update_memory`:

```python
state = MerchantSessionState()   # keep per session
session = MerchantSessionContext(session_id=sid, merchant_id=mid, operator=who)

async for event in agent.stream_turn(messages, session, state):
    send(to_sse(event))

await agent.update_memory(messages, session)   # after the reply
```